**Q: When Claude runs the tau2-bench sweep with the eval-audit-and-sweep skill, it'll cut the Opus configurations if the run looks slow or pricey, won't it?**

The skill tells it not to. The tau2-bench reference in the Picking the Right Model workshop's eval-audit-and-sweep skill defines a cell list, the set of model, thinking and effort combinations to run, covering `claude-haiku-4-5`, `claude-sonnet-4-6` and `claude-opus-4-7`. Its instruction to Claude reads: "Drop a model from this list only if the user lacks API access to it; do not trim for cost or time." Missing API access is the one stated reason to remove a model. The workshop demo saves time in a different place, by running 20 of the 50 airline tasks.